The Validation Loop is an advanced pattern for Claude Code slash commands in the interactive-commands reference of the plugin-dev plugin's command-development skill (anthropics/claude-plugins-official). Its example frontmatter is `allowed-tools: AskUserQuestion, Bash`. The command collects settings with AskUserQuestion, a tool that asks questions with options, then checks that required dependencies are available, settings are compatible and no conflicts exist. If validation fails, it shows the errors, asks the question below, and retries, proceeds or exits based on the answer.

```markdown
Question: "Configuration has issues. What would you like to do?"
Header: "Next step"
Options:
  - Fix (Adjust settings to resolve issues)
  - Override (Proceed despite warnings)
  - Cancel (Abort setup)
```